**The output contract of xlsx-author**

xlsx-author, a skill in the earnings-reviewer plugin of Anthropic's financial-services repository, sets an output contract for the Excel files it has Claude produce in headless runs. The workbook is written to this path:

```
./out/<name>.xlsx
```

If `./out/` does not exist, Claude is told to create it. The final message must then return the relative path of the file, so that the orchestration layer can collect it.